**Changing the subject doesn't end the refusals**

A user of an assistant built on `claude-haiku-5-5` has one request refused, moves to an unrelated topic, and is refused again. The new message isn't the problem. The Claude API conversation still includes the earlier refused exchange, and the same model goes on declining while it's there. The application can continue on whichever model answered the retry, reword the offending turn, or drop it; in a message thread it opens another thread. The thing to look for is the declined turn.